An `organization_principals` entry in the Claude Tag gateway sample (anthropics/claude-tag-wif-gateway-sample) gives every agent in an organization the same access without pinning each one. It is keyed by the organization's subject prefix, everything in its agents' subjects up to and including `/agent/`:

```
wimse://identity.anthropic.com/org/<YOUR_ORG_ID>/agent/
```

The prefix must be complete and end in `/agent/`. On any other value the gateway refuses to start, so one organization ID can never match another that merely begins with the same characters.